**Q: Oops, I pressed `r` on the wrong row in Claude Code's list of blocked actions, and the dialog is still open. How do I undo that?**

Press `Enter` on that row before you press `Esc`. On the **Recently blocked** tab of `/permissions` in the terminal, where you approve actions that auto mode's classifier blocked, `Enter` takes back an approval whether you gave it with `Enter` or with `r`. The timing matters because `Esc` closes the dialog and applies your approvals.

If you'd rather abandon everything you approved during this visit, press `Ctrl+C` twice. That closes the dialog and discards your approvals.